**Is there some way to look at my ad and marketing numbers from inside Claude?**

Yes. Windsor.ai Ads and Marketing Data is a plugin listed in the Claude marketplace on claude.com, and it is built for that job. It brings advertising and marketing data into Claude through Windsor.ai, the service that connects to the underlying platforms. The plugin's listing names three places where the analysis can happen: Claude, Cowork and Claude Code. A marketer working in Claude or Cowork and a developer working in Claude Code can therefore use the same plugin to examine data from platforms such as Google Ads and Meta Ads.